Some labs already have a data schema or a file output format of their own and want instrument data to follow it rather than the Allotrope standard. Those teams can still start from Claude's conversion skill for raw instrument files and customize it to target their schema or format. The skill to adapt is `instrument-data-to-allotrope`, known as Instrument Data to Allotrope.